`agent.mcp_elicitation` in Claude Managed Agents on Amazon Bedrock (beta) starts a wait that has no default answer and no time limit. The event signals that an MCP server needs a person to act before it can finish a tool call, and the client answers with `user.mcp_elicitation_response`. One restriction applies: the answer can be given only while the session accepts events, and a terminated or archived session accepts none.